After a deploy restarts her service, the developer of an invoicing tool rebuilds its state from the agent's session history. Her code treats every approval that it finds there as permission to send the matching invoice.

That rule is too loose for Claude Managed Agents. The invoice function is a custom tool, which her application runs, and an approval is a `user.tool_confirmation` event that answers a call whose `evaluated_permission` is `ask`. When reading history with `events.list()`, a confirmation counts only if it has a `processed_at`.

The check matters because an interrupt can close a call while someone is approving it, and the confirmation for a closed call still returns 200. Her recovery code should filter the listed confirmations to those with `processed_at` and ignore the others. It should also skip any call that closed before she ran it.